No findings, no score and no headings should be written for a TestDino audit until the audit context has come back from the TestDino MCP server. Claude gets that context through a read-only request in one of two forms:

```text
get_audit_report   action: "context"
test_audit         action: "analyze"
```

The first line is the current tool. The second is the legacy tool, and for this purpose it is called without a `score`. Both the wait and the two calls are prescribed by the TestDino plugin's `testdino-audit` skill.